**Q: Daemon or non-daemon threads for a Python Managed Agents client with async tools? I'd normally make them all daemons.**

Use both kinds, split by job. A Claude Managed Agents client with async tools does its approvals and custom tool runs in background threads so the main loop can keep reading the event stream. Start approval threads with `daemon=True`, so an approval nobody has answered doesn't hold up the program's exit. Leave tool-running threads non-daemon, so a tool that is already running finishes before the program exits.

```python
import threading

# confirm asks for approval; run executes the custom tool
threading.Thread(target=confirm, args=(event,), daemon=True).start()
threading.Thread(target=run, args=(event,)).start()
```

Making every thread a daemon would give up the guarantee that running tools finish first.